A stability-ordered layout is the cache-friendly way to arrange a Claude API prompt. Content that never changes comes first, before any `cache_control` breakpoint, and forms the global prefix. Content that changes per session follows that global prefix and is cached per session. Content that changes per turn goes at the end, after the last breakpoint. Since prompt caching is a prefix match, this sequence keeps frequent changes from invalidating the steadier material ahead of them.